**A customer approved our Claude billing link without `offline_access`. If they approve again with it, do we end up with two connections?**

You end up with one. In Claude Platform OAuth (beta), going from `billing:attribution` to `billing:attribution offline_access` is a new authorization request with different scopes. When the customer approves it for the same user profile (the record in your organization that represents the customer) and you exchange its code, the new connection replaces the earlier one. The earlier connection's tokens are revoked, including its current access token, so switch to the tokens from the new exchange.

Unlinking revokes tokens in the same way. Whether the customer unlinks or you do, the connection's tokens are revoked, the current access token among them.